**Release requirement for `store.model_request_retention_days`**

`store.model_request_retention_days`, the self-hosted Claude Managed Agents setting that stops and deletes model reply records when it is `0`, makes an earlier release of the server fail to start. Apply it in this order:

1. Upgrade every server to the latest release.
2. Set `store.model_request_retention_days`.
3. Restart your servers.